**I reloaded the redirect tab during an MCP Inspector CLI login and got a page telling me sign-in hasn't finished. Why wouldn't it just accept the callback?**

The OAuth callback listener shared by the MCP Inspector CLI and TUI responds only to the flow currently in progress. Three kinds of request are ignored: a callback whose `state` value belongs to a different flow, a repeat callback, and a request sent to the wrong path. Reloading that tab sends the same callback again, which counts as a repeat. For any ignored request, the browser is shown a page stating that sign-in has not finished, so it never claims a success that this request didn't produce.